**I had the impression that Claude's Commercial Legal plugin only reviews contracts and stops there. Is that all it does?**

No, review is only one of the jobs that the Commercial Legal listing in the Claude marketplace describes. The plugin does three more things. It tracks renewals and cancel-by deadlines before they are missed. It routes escalations to the right approver. It also translates reviews into summaries for business stakeholders, which the listing describes as summaries those stakeholders "will actually read." All three sit alongside the plugin's review of vendor agreements, NDAs and SaaS subscriptions against a sales-side or purchasing-side playbook.